An eligible organization that wants to accept a BAA and turn on a HIPAA-ready configuration for Claude doesn't have to pick one Enterprise purchase route over the other to get them. Buying online (self-serve) and buying through Anthropic's Sales team (sales-assisted) both make them available. Enabling the configuration and accepting the BAA happen in organization settings. Among the items included in the Claude Enterprise plan, this one is called HIPAA-readiness.